**Casting a wide net, then narrowing it with Claude**

Retrieving extra candidates and then filtering them is one way to pursue more accurate, contextually appropriate answers from a knowledge base. A vector database supplies a broad pool of documents for the query, and Claude selects the few that bear most directly on it. Only those few become context for the response. The Claude Cookbook guide on retrieval augmented generation (July 2, 2024) describes this design as combining vector-based retrieval with LLM reranking, where LLM stands for large language model.